When a quote needs a labor, burden or margin rate, four outcomes are possible, and they are checked in a fixed sequence. A set `MFG_*` variable wins. Without one, a confirmed rate from the plant profile applies, and failing that, a placeholder from the profile. If all three come up empty, the cost line depending on that rate is blocked. The quote-build skill of Claude for Manufacturing takes this sequence from "Resolving a rate" in `shared/secret-config.md`.